Installing a Claude plugin delivers the plugin's files to the person who installs it. An API key or any other secret stored in one of those files would therefore be handed to every installer. For that reason, a developer who adds a remote MCP server as a connector keeps secrets out of `.mcp.json`, the file at the plugin root that references the server by its URL.